**We're building a chat window on Claude Managed Agents in Go, and I'd love for the agent's reply to appear while it's being written. Is there a switch for that?**

Yes, the feature is called live previews, and you opt in when you open the session's event stream. Set the `EventDeltas` option to include `"agent.message"`:

```go
EventDeltas: []anthropic.BetaManagedAgentsDeltaType{"agent.message"},
```

The value is a slice of `anthropic.BetaManagedAgentsDeltaType`, part of the Go SDK's beta API. With it set, the stream carries `event_delta` events, which are incremental pieces of the agent's message. The SDK assembles those pieces: pass every event to the `Accumulate` method of an `anthropic.BetaManagedAgentsEventAccumulator`, and on an `event_delta` call its `AgentMessageText(event.EventID)` method to get the text so far for your window.